**Glossary for Claude Enterprise cost classification**

These terms come up when working with project tags, a beta feature for Claude Enterprise organizations.

**Project tag.** A label that an organization places on a claude.ai project, made of a tag key and a value. Project tags sort Claude Enterprise usage and cost by the organization's existing codes, and reports group their figures by project tag.

**Tag key.** The category that you report on, such as `cost_code` or `team`. A tag key either takes any valid value or is limited to the values on a list that it keeps.

**Tag.** The word that claude.ai uses for a tag key. An owner who mentions the "`cost_code` tag" in the interface means the tag key.

**Value.** The code itself. In `cost_code` = `CC-2075`, the value is `CC-2075`.

**Admin API.** The interface through which an organization's own systems set project tags. Tagging one project follows this order: look up the tag key, add the value when the tag key requires it, find the project's ID, then set the tag. Afterward, reports count that project's usage under the value.

**Report grouped by tag key.** A report that adds up usage and cost by value. Projects that share a value appear under one total.

**Spend Limits API.** A separate API for setting a spend limit on each member of an organization. Choose it over project tags when the goal is a per-member limit rather than classification.